A business owner reading the sample review first gets a brief summary of the contract, then the red-flag clauses to push back on before signing, then the yellow-flag clauses to negotiate if possible. Next are the green key terms worth noting and a table that serves as a negotiation playbook. A not-legal-advice disclaimer and a note on the exported redline DOCX finish it. This is the order used in `flagged-summary-saas.md`, the SaaS agreement example for the contract-review skill in Anthropic's Small Business plugin.